**Q: My fixed-length chunks keep ending mid-sentence with words chopped off. I figure I have to throw out this approach completely for my Claude on Vertex AI RAG pipeline, right?**

No, you can keep it and add overlap. Size-based chunking, which splits a document into pieces of roughly equal character or word count, is known for cutting off words and losing context in RAG (Retrieval Augmented Generation) pipelines. The fix is to let each chunk include some characters from its neighboring chunks. Text near a boundary then appears in more than one chunk, which preserves context better and avoids abrupt cutoffs. As an example of scale, a basic character-based implementation can use chunks of 150 characters with an overlap of 20 characters.